**Why a Claude Code process on an SSH host can be ended by session cleanup**

A user who hasn't opened a remote session in a long time may still have Claude Desktop on third-party (3P) connected to the SSH host, since starting the app reconnects it to the hosts used last, regardless of age. Over that connection, automatic cleanup stops an idle session's Claude Code process before deleting the session, provided the app is aware of no work in it. Work hidden from the app is stopped along with it. WSL sessions differ, as their processes aren't ended. This behavior comes from setting `codeSessionRetentionIncludeSshAndWsl` to `true`, available from version 18.19841.0.